**I installed my Claude artifact as an app. Where did it go?**

On macOS, apps made with the Install as app beta are in the Claude Apps folder, inside the Applications folder in your home folder. Spotlight and the Apps launcher also find them. To keep one in the Dock, right-click its icon and select Options > Keep in Dock.

Windows lists it in the Start menu's Claude Apps folder, and you can also open it from the shortcut on your desktop.

Claude Desktop can launch it too. Select "Open installed app" on the artifact, or go to File > Apps, select the app, and select "Open." On Windows, File is under the menu button (☰).